**Q: My Managed Agents prompt says "use workflows when appropriate." What would a sharper version contain?**

It would name two groups of tasks in the agent's own domain: the large ones that call for a dynamic workflow run (a many-agent job the agent writes and starts itself), and the small ones the agent does without a run. Scanning a whole repository or checking many sources are typical large tasks. Here is a system prompt for a contract-review agent in Claude Managed Agents (beta) that covers both sides:

```text
You review contracts. When you're asked to review more than a few contracts, start a workflow run that reads them in parallel and combines the findings. Review one or two contracts yourself, without a run.
```

Swap in your own tasks, and keep the last sentence's job intact. Every agent in a run uses tokens, so the small cases should be spelled out.